A paralegal has practiced individual prompting techniques on small examples. What she has not seen is how they come together in a full-length prompt for professional work like hers.

Chapter 9 of Anthropic's Prompt Engineering Interactive Tutorial, in the anthropics/courses GitHub repository, is titled Building Complex Prompts (Industry Use Cases). It belongs to the Advanced level and lists these parts:

- Complex Prompts from Scratch - Chatbot
- Complex Prompts for Legal Services
- Exercise: Complex Prompts for Financial Services
- Exercise: Complex Prompts for Coding
- Congratulations & Next Steps

The chatbot and legal services parts come first, and the financial services and coding parts are the ones marked as exercises. The paralegal finds her own field in the legal services part, then practices by working the two exercises in other domains.